Changes to a webhook endpoint's configuration and removals of an endpoint both leave entries in the Claude Compliance API activity feed. In either entry, `webhook_endpoint_id` tells which endpoint was involved, and `workspace_id` may or may not be present. A configuration change has the type `platform_webhook_endpoint_updated`, while a removal has the type `platform_webhook_endpoint_deleted`. Rotating the signing secret has its own type, `platform_webhook_endpoint_secret_updated`.